**Token budgets, `user_profiles`, cache diagnostics and workspace ID helpers**

Token budgets and `user_profiles` were added to the Anthropic Python SDK in version 0.96.0 on 2026-04-16. The cache diagnostics beta gained support in version 0.102.0 on 2026-05-13, and cache diagnostics later reached general availability in version 1.9.0 (2026-09-28). Helpers for accessing the workspace ID in response headers came in version 0.123.0 on 2026-08-18.